**Q: If I just type "add wallets" in Claude Code with the TRES Finance plugin installed, does that kick off the whole 8-step onboarding?**

It isn't meant to. The tres-onboarding skill, which runs the full onboarding of a new entity, is reserved for requests that ask for onboarding. A single task asked for on its own goes to a dedicated skill:

| Request | Skill |
|---|---|
| "add wallets" | tres-wallets-upload |
| "validate balances" | tres-asset-balance-validation |
| "run a commit" | tres-data-collection-commit |

So "add wallets" with no mention of onboarding is handled by tres-wallets-upload alone. To get the full pipeline, ask for it explicitly, with something like "onboard a new entity."